Where does an OAuth token go when Claude's Messages API connects to an authenticated Model Context Protocol server? It belongs in the server's own definition within the `mcp_servers` array, next to `type`, `url` and `name`, as in `"authorization_token": "YOUR_TOKEN"`. A server that asks for no token can be defined without it. The beta MCP connector supports OAuth Bearer tokens through this optional string, `authorization_token`.